The `thinking` field on a Claude Messages API request (`messages/create`) is configured through its `type`, which takes one of four values. `"adaptive"` lets Claude determine whether and how much to think. `"disabled"` means no thinking. `"between_tools"` drops up-front thinking and returns progress updates with text. `"enabled"` selects extended thinking, a deprecated mode with a token budget. Which values a request can use depends on the Claude model.

```json
{"thinking": {"type": "adaptive"}}
```